A normal answer needs no recovery. If `claude-opus-5-5` responds to "How do I prevent buffer overflows in C?" without refusing, Anthropic's Python example for the fallback credit beta (`fallback-credit-2026-07-01`) keeps that response and never calls the fallback model. If it refuses, the example retries on `claude-opus-4-8`. Either way, `print(response.model)` at the end reveals which model produced the final response. The branch is decided by `stop_details`: the code sets `details = response.stop_details` and enters the retry logic on `if details and details.type == "refusal":`.